Do the scan-derived records that Anthropic keeps outside your own key contain your conversations? They don't. When you use a customer-managed encryption key (CMEK), Anthropic's automated safety scans yield records such as match indicators and pattern identifiers, which are kept under Anthropic-managed encryption and can still be read after you revoke the key. Anthropic calls these records safety screening metadata.